The approve endpoint of the Claude Enterprise Spend Limits API, `POST /v1/organizations/spend_limit_increase_requests/{id}/approve`, takes the member's new cap from the admin. The increase request itself carries no requested amount, so `amount` is supplied at approval, in minor units such as cents.

```python
client = anthropic.Anthropic()

increase_request = client.beta.organization.spend_limits.increase_requests.approve(
    "slir_01AbCdEfGhIjKlMnOpQrSt", amount="75000", suppress_notification=True
)

print(f"status: {increase_request.status}")
```

To turn the request down, skip this Python SDK call and send the same request ID to the deny endpoint. Both endpoints require the `write:spend_limits` scope.